Getting two test organizations under a shared parent is the goal when every Compliance API endpoint has to be tried. The Claude Enterprise one comes through an Anthropic representative, and where one already exists, its primary owner can turn on the API in claude.ai. The Claude Console one is self-created at `platform.claude.com` with the same email address. To join them, the primary owner of the Claude Enterprise organization signs in to claude.ai and, on the Organization and access page under **Organization settings**, uses **Merge organizations**.